**`gcloud storage buckets notifications create` for EFS buckets**

This command attaches a Pub/Sub notification to a Cloud Storage bucket. Platforms offering Enterprise Frontier Safeguards (EFS, in beta, which Google Cloud calls Preview) on Claude models on Google Cloud run it twice per EFS bucket, once for each prefix, so that no Safety Case to review or Safety Notice is missed. Enable the Pub/Sub service in the bucket's project first.

```bash
gcloud services enable pubsub.googleapis.com --project=BUCKET_PROJECT_ID

gcloud storage buckets notifications create gs://YOUR_BUCKET \
  --topic=efs-cases --event-types=OBJECT_FINALIZE \
  --object-prefix=review-cases/ --project=BUCKET_PROJECT_ID

gcloud storage buckets notifications create gs://YOUR_BUCKET \
  --topic=efs-cases --event-types=OBJECT_FINALIZE \
  --object-prefix=review-notices/ --project=BUCKET_PROJECT_ID
```